Ten minutes before a meeting, a release manager sees that her agent is still running a long shell command. She wants a summary right away and doesn't want to lose that command. Her team's app uses the TypeScript Agent SDK, and it can send this `SDKUserMessage` while the turn is running:

```typescript
import { randomUUID } from "node:crypto";

const message: SDKUserMessage = {
  type: "user",
  message: { role: "user", content: "Skip the integration tests and summarize what you have so far" },
  parent_tool_use_id: null,
  uuid: randomUUID(),
  priority: "now",
  origin: { kind: "human" },
};
```

The `uuid`, `priority: "now"` and human `origin` work together. On Claude Code v2.1.286 or later, the shell command moves to the background and Claude reads the new instruction in the same turn. A `"now"` message without that origin interrupts the turn instead.